**Q: We've set 95 percent as the goal for every quality metric on our Claude customer support agent. I figured nothing can reasonably be held to a perfect score. Is that fine?**

Two metrics call for 100 percent. The first is response accuracy: the correctness of general company and product information Claude gives the customer, judged against the information Claude was given in context.

The second is content generation effectiveness, which measures whether Claude recognizes when to generate informational content and how relevant that content is. For a car insurance agent, that means identifying the right moment to generate a quote and getting the quote right. The target is 100 percent because this information is vital to a successful customer interaction. Raise both goals from 95 to 100.